**Should I wrap the Claude beta tool runner in a handler for `thread_unsupported_request`? I never asked for threads and don't want a long job to die over one.**

No handler is needed for that error. The runner uses a message thread (the beta Messages API feature that keeps a conversation on the server for a short time) by default, in SDK releases that ship the thread helper and on platforms that support threads. That built-in thread is set to `continue_unthreaded`. When the API answers `thread_unsupported_request`, the runner re-sends the rejected turn with no `thread` field and leaves the field off every turn after it, so the run goes on as ordinary requests. This differs from a thread helper that you create yourself, which passes the error to your code unless you set `continue_unthreaded`.